Before coding a command-line tool with `list`, `show` and `dump` subcommands for conversations that staff hold with Claude on their laptops, a developer at a construction firm wants to know the routes, the permission and the throttling.

Each subcommand maps to one local session endpoint of the Compliance API, available to Claude Enterprise organizations:

| Subcommand | Endpoint | Returns |
| --- | --- | --- |
| `list` | `GET /v1/compliance/apps/sessions/local` | Metadata for many sessions |
| `show` | `GET /v1/compliance/apps/sessions/local/{session_id}` | One session's metadata |
| `dump` | `GET /v1/compliance/apps/sessions/local/{session_id}/messages` | One session's transcript |

The Compliance Access Key needs the `read:compliance_user_data` scope for all three; an Admin API key gets 403 Forbidden. Throttling logic has one budget to track, the shared Compliance API rate limit. The second request budget that governs the remote session endpoints does not apply to these three.